# Filling in an internal model catalog entry for Claude Opus 5.6

A platform team keeps one record per model. These notes explain what goes in each field for Claude Opus 5.6 and how readers should take it.

**Platforms.** Enter six: the Claude API, Amazon Bedrock (bedrock-runtime), Claude Models on Google Cloud (Google managed), Microsoft Foundry, Claude Platform on AWS and Claude Models on Google Cloud (Anthropic managed). Attach a condition to Foundry, where the model works only under the **Hosted on Anthropic** hosting option.

**Model ID.** The field needs two values. Five platforms take `claude-opus-5-6`. Amazon Bedrock (bedrock-runtime) alone takes `global.anthropic.claude-opus-5-6`.

**Latency.** Enter Moderate, and label the field as comparative. The rating places the model relative to the current Claude lineup. A caller's measured wait depends on how long the prompt is, how long the output is and how much thinking effort applies, so the field should hold no millisecond figure.

**Default effort.** Enter `medium`. This is the default of the effort parameter on the Claude API, the parameter that steers how deeply the model thinks. Allow the field to be empty for other records, because a Claude model with no listed value does not support effort.

**Cutoffs.** Keep two fields even though they match here. The reliable knowledge cutoff, the date through which the model's knowledge is most extensive and reliable, is October 2026. The training data cutoff is October 2026 as well. Neither should be confused with the release date, which was December 21, 2026.